`svc/$server` is the port-forward target for reaching a restored self-hosted Claude Managed Agents server on Kubernetes. The variable `$server` holds the name of the server's Deployment, and the forward exposes the server on local port 8400:

```bash
server=$(kubectl -n cma-server get deployment -l anthropic.com/role=server -o jsonpath='{.items[*].metadata.name}')
kubectl -n cma-server port-forward --address 127.0.0.1 svc/$server 8400:8400
```

Leave the forward running. Open a second terminal, point your client at the server there, and use that terminal for the steps that remain.